**Context cost of Claude Code extensions**

Context cost refers to the share of Claude's context that an added Claude Code feature consumes, and every feature you add consumes some. Adding too much causes two problems. It can fill up the context window. It can also add noise that makes Claude less effective, so that skills may not trigger correctly or Claude may lose track of your conventions.